Clustering and visualizing CITE-seq cells on both RNA and protein relies on the joint latent space that totalVI learns. In `citeseq_totalvi.md`, part of the scvi-tools skill in Anthropic's Bio-Research plugin, `sc.pp.neighbors` is pointed at `"X_totalVI"`, and `sc.tl.umap` and `sc.tl.leiden` run next.

```python
adata.obsm["X_totalVI"] = model.get_latent_representation()
sc.pp.neighbors(adata, use_rep="X_totalVI")
sc.tl.umap(adata)
sc.tl.leiden(adata, resolution=1.0)
sc.pl.umap(adata, color=['leiden', 'batch'])
```

The `obsm` entry that these scanpy steps build on is filled from the trained model by `get_latent_representation()`.